# `options.managedSettings` in `resolveSettings()`

`options.managedSettings` carries policy-tier settings supplied by the embedding host to `resolveSettings()`, the alpha TypeScript Agent SDK function that resolves effective Claude Code settings. Its type is `Settings` and its default is `undefined`. The option follows the same rules as `managedSettings` in `Options`, with one exception: `resolveSettings()` doesn't execute a configured `policyHelper` subprocess, so the snapshot can include settings that a live session drops.

```typescript
import { resolveSettings } from "@anthropic-ai/claude-agent-sdk";

// hostPolicy is a Settings object supplied by the embedding host
const resolved = await resolveSettings({ managedSettings: hostPolicy });
```